The doctrine of equivalents (DOE) gets a separate pass in `fto-triage`, the freedom-to-operate skill in Anthropic's ip-legal plugin. Claude is told to chart literal infringement first. Then, for any claim element marked "no," it notes whether a DOE read is plausible, on insubstantial differences or function-way-result. The skill has this analysis flagged as requiring attorney judgment, since prosecution history estoppel and claim vitiation are common bars and the triage does not adjudicate them.